On Claude Platform, "thinking title" is the name for a one-line report of the task Claude currently has in hand. The Messages API sends these lines over the stream during thinking, which gives an interface something to show while a long stretch of reasoning runs. The feature is in beta, works on Claude 4 and later models, and needs a streaming request with `thinking.display` set to `"titles"` plus the `thinking-display-titles-2026-12-01` beta header. One sample title reads "Outlining the bulk copy and change capture step."